A researcher has used a personal Claude account for her projects, and her lab has just invited her to its Claude Team organization. She is about to download her data and paste the important chats in by hand.

She may not need an export. A Claude user joining a Team or Enterprise organization can bring much of their work directly into the organization's workspace by moving their personal account to the organization. Two limits apply. Not everything moves, and the move is possible only if she uses the same email address for her personal account and for the organization. If her personal account uses a private address while the lab invited her university address, this route isn't open to her.